**Commentary on a nightly loop over linked organizations**

This shell loop reads Security posture results from Anthropic's Compliance API for several linked organizations. Each call covers one organization, and a Compliance Access Key for the parent organization can name any of them.

```bash
while read -r org; do
  curl --fail-with-body -sS \
    "https://api.anthropic.com/v1/compliance/organizations/$org/security_posture" \
    -H "x-api-key: $ANTHROPIC_COMPLIANCE_ACCESS_KEY" \
    -H "anthropic-version: 2026-10-21" \
    -o "posture-$org-$(date +%F).json"
done < organization_ids.txt
```

**Why it runs on a schedule.** Triggering the loop only after someone edits a setting would miss some changes. An end date arriving, for example, can change a result while the settings remain exactly as they were.

**What each pass writes to the activity record.** A request records one `compliance_api_accessed` activity under four conditions: the key check passes, the scope check passes, the version check passes, and the URL has no query parameter. This applies to a key for the parent organization and to a key for a single organization on Claude Enterprise. The loop sends `anthropic-version` and a bare URL, so with a valid key holding `read:compliance_org_data` or `read:org_audit`, it meets all four.

**Why activities can outnumber good files.** The outcome of the request plays no part in recording. Suppose the list has ten organizations and one returns 503 `overloaded_error` with `posture_evaluation_failed`. That failed read is recorded like the nine successful ones, giving ten activities. Retrying it after `retry-after` is a further request and makes eleven.

**How to tell the activities apart.** All of them carry `organization_uuid` as `null`, because the key is for the parent organization. The `url` field names the organization that each request read, so group by the ID found in `url`.